An energy company's security team, approved for Anthropic's Cyber Verification Program, is building a vulnerability explainer that calls Claude from a new Google Cloud project. A developer has taken screenshots of the cloud console to show that the project belongs to the company.

The proof that Anthropic uses is a linked cloud account, created in three stages after checking for reasons to wait. First, identify the account by entering its ID in the Verification Portal. Second, grant verification access: a project admin runs a short setup in the cloud, giving Anthropic read access that differs by cloud and can be removed later. Third, verify: the portal checks the result, and the project ends up showing as Linked.

The team then turns on the program's access levels under **Access on linked accounts** on the program's page. The portal can request billing details first, and changes can take time to arrive.